Out of shell habit, Dominik tries to give his documentation bot everything at once by putting an asterisk in its list of allowed abilities. He expects pattern matching.

The Claude Agent SDK doesn't match patterns there. Its `skills` list, which controls which skills (`SKILL.md` instruction packages) Claude can invoke, accepts exact skill names only. When an entry can't work as an exact name, `query()` rejects the list before the session starts. The supported way to let Claude invoke every discovered skill is the string `"all"` in place of a list:

```python
options = ClaudeAgentOptions(skills="all")
```

In TypeScript the equivalent option is `skills: "all"`. If Dominik later wants a subset, he spells out each skill's name in full.